**Q: Blog, email, organic social. What does the campaign-plan skill say each is good for, and how much work is it?**

All three are owned channels in the Channel Selection Guide of the campaign-plan skill, part of Anthropic's marketing plugin. A blog or website suits SEO (search engine optimization), thought leadership and education. It is measured by traffic, time on page and conversions, and takes medium effort. Email suits nurture, retention and announcements, is measured by open rate, CTR (click-through rate) and conversions, and is rated low-medium effort. Organic social suits awareness, community and brand building, with engagement, reach and follower growth as typical metrics and a medium effort rating.